**Who should own Claude Enterprise internally after launch?**

Designate a program owner. Anthropic's administrator guide ties the long-term success of a Claude Enterprise deployment to internal ownership and feedback loops, and naming that owner is its first recommendation. It also suggests considering a lightweight Center of Excellence, a group that curates the organization's prompts, Skills and playbooks. Skills are folders of instructions, scripts and resources that Claude loads dynamically to do better on specialized tasks. The program owner is a direct recommendation, while the Center of Excellence is offered as an option to weigh.